An application that expects roughly 2,000 tokens of thinking and output from Claude Opus 5.6 should budget about 4,000 if the request uses strict tool use or structured outputs. Token use in these requests can exceed what the response returns. Such an application should also retry on status 429 or 529, both of which can occur as the API compiles a JSON output schema. The doubled figure goes in the Messages API parameter `max_tokens`.